Dollars aren't what the localization manager at a translation agency is after. She wants token counts per client code, and a developer has started estimating them by dividing cost by a guessed rate.

No estimate is needed. Alongside its cost endpoint, the Usage and Cost Analytics API has a usage endpoint that reports tokens. The developer sends it the parameters already used for cost: the same `starting_at` and `ending_at`, and group-by values such as `claude_project_id` or `tags.claude_project[cost_code]`, where `cost_code` is the key of a project tag set on the agency's claude.ai projects.

The parsing code needs one change, since each row carries `usage` where a cost row carries `cost`. In the C# and Go SDKs those fields are `Usage` and `Cost`. The request can cover up to 31 days. This grouping is in beta and limited to Claude Enterprise organizations with access to project tags.